About 180 complex predictions are needed to re-predict 30 binder designs with 2 predictors and 3 seeds each, before counting monomer refolds and controls. That is the example for check A1 (out-of-objective re-prediction) in the budget note of binder-gauntlet, Anthropic's skill for validating designed binders in the anthropics/life-sciences repository. Adding the later binding checks A6–A9 for 10 leads roughly doubles the total, and the developability work in Part B costs only CPU-minutes. To turn such counts into time, Claude is instructed to time a single complex prediction on each predictor and multiply.